# Two ways a Claude Managed Agents session waits, compared

A session (one run of an agent in Claude Managed Agents) can halt without being finished. One cause is a tool call that needs approval, and another is a budget that has been reached. The client treats them differently, in any SDK language.

| | Tool call awaiting approval | Budget reached |
|---|---|---|
| Signal | A tool-use event whose `evaluated_permission` is `ask` | `session.status_idle` with `stop_reason` `budget_reached` |
| What resumes it | A `user.tool_confirmation` event | Changing or removing the budget, and nothing else |
| Client's move | Answer when the tool-use event arrives | Break out of the event loop |

**Approval pauses.** An `evaluated_permission` of `ask` means the call is held until the client confirms it. The held call waits indefinitely, so the client has to respond to each such event with `user.tool_confirmation` on arrival. The cost of neglecting one goes beyond that single tool: without async tools, the paused call also blocks new messages to the session.

**Budget pauses.** The loop that reads session events has two exits. It leaves on `session.status_terminated`, and it leaves on `session.status_idle` whenever the `stop_reason`, the field that says why the session went idle, is something other than `requires_action`. The value `budget_reached` meets that second test, so the loop ends. The session is still resumable, though, because `budget_reached` is not a terminal stop reason.

Suppose an agent is refactoring a repository. If it requests a `bash` call marked `ask`, the client stays in the loop and sends the confirmation. If the session later idles with `budget_reached`, the client exits the loop and can report that the run is waiting on a budget change or removal.